Priya, a freelance developer, pastes her Anthropic key into every script she writes and has to edit each one whenever the key changes. The Anthropic Python SDK (the `anthropic` package) makes that unnecessary. The Claude Cookbook's retrieval augmented generation (RAG) guide, published July 2, 2024, keeps the key in the `ANTHROPIC_API_KEY` environment variable and creates the client like this:

```python
import os
import anthropic

client = anthropic.Anthropic(
    # This is the default and can be omitted
    api_key=os.getenv("ANTHROPIC_API_KEY"),
)
```

Passing `api_key` from that variable is already the default behavior, so Priya can leave the argument out and write `anthropic.Anthropic()`. The client picks up `ANTHROPIC_API_KEY` from the environment on its own. She needs to set the variable before creating the client, and her scripts then contain no key.